**Why plugin `.mcpb` bundles stop after desktop extensions are turned off**

Plugins' `.mcpb` bundles, even those from an organization's own plugins, can stop running in Claude Desktop after an administrator explicitly disables desktop extensions. Hooks keep running in that state, yet any action they would check through a stopped server goes unchecked and proceeds by default. The cause is `isDesktopExtensionEnabled` being written as `false` in the managed configuration. An administrator of a third-party (3P) deployment who wants desktop extensions off while those plugin bundles keep working leaves that key unset instead.